Reading the arguments of a tool call from a Claude response in Go takes two steps: find out which content blocks are tool calls, then decode their input into your own struct. With the Anthropic Go SDK, the first step is a type switch on `block.AsAny().(type)`, because blocks arrive as `ContentBlockUnion` values. For the second, pass the raw JSON string from `variant.JSON.Input.Raw()` to `json.Unmarshal`.

```go
switch variant := block.AsAny().(type) {
case anthropic.ToolUseBlock:
    var in struct {
        A int `json:"a"`
        B int `json:"b"`
    }
    if err := json.Unmarshal([]byte(variant.JSON.Input.Raw()), &in); err != nil {
        log.Fatal(err)
    }
}
```